To spare Microsoft's service from having to reach an agency's Claude for Government host during deployment, an administrator avoids typing the manifest's web address into the Microsoft 365 admin center. This holds whether the early access Claude for Microsoft 365 add-in is deployed from **Settings > Add-ins** or from **Settings > Integrated apps**. In both places the administrator uploads the copy already saved on the device, the XML manifest named `manifest-fedstart.xml`, which directs Office to the add-in's location.